**Q: I call `makeColors` in my Claude Code mod, and I assumed that was enough to repaint the Desktop app's Code tab. What else do I need?**

`makeColors` builds the theme, and `$.theme.set` applies it. Make that call when a session starts, in `hooks/register.js`:

```javascript
import { makeColors } from './make-colors.js'

const { theme } = makeColors({
  label: 'Paper',
  light: {
    gray: { anchors: { 'surface-0': '#efe6d3', 'text-primary': '#2a241d', 'text-muted': '#6a5f50' } },
  },
  dark: {
    gray: { anchors: { 'surface-0': '#1f1a15', 'text-primary': '#f0e7d7', 'text-muted': '#aca08d' } },
  },
})

export function register(on) {
  on('session.start', async ($, e, next) => {
    await $.theme.set({ colors: theme })
    return next(e)
  })
}
```

Start a new local session to check, with Claude Code v2.1.324 or later in the Code tab. Another `$.theme.set` call from any mod removes these colors, so run one theme-setting mod at a time.